Claude can view and analyze images that a user uploads. This ability concerns images coming in, and it stands apart from image creation: Claude does not generate photos or illustrations the way image-generation tools do. A user can therefore upload a photo and have Claude analyze it. More detail is in the Claude Help Center under "Uploading files to Claude".